# Checklist: inventorying Claude Tag settings across Slack

This checklist is for an engineer at a Claude Enterprise organization who must report how Claude Tag is configured in each Slack channel. The Claude Tag API became available in beta on October 23, 2026.

**1. Confirm the organization type.** The API was released for Claude Enterprise organizations. It was not available to Claude Platform (Claude Console) organizations.

**2. Request a key from the right person.** Calls use an Admin API key that your primary owner creates in claude.ai. Two scopes exist, `read:claude_tag` and `write:claude_tag`. For an inventory, ask for `read:claude_tag`.

**3. Record the fixed values.**

```text
Endpoints:   /v1/organizations/claude_tag/
Beta header: experimental-claude-tag-2026-10-21
Scope:       read:claude_tag
```

The header ends in `2026-10-21` even though the API became available on October 23.

**4. Report effective settings.** Settings exist on Slack channels and on Slack workspaces. The API shows which settings apply in a given channel and where each one comes from, so include both pieces in the report. The same endpoints can also change settings and attach Access bundles, which an inventory does not need.

**5. Refresh neighboring Enterprise entries.** If your admin tooling tracks other Enterprise features, two labels changed in the same period:

- Inference hooks left beta for Claude Enterprise organizations on October 20, 2026.
- The `usage_report`, `cost_report`, `user_usage_report` and `user_cost_report` endpoints of the Claude Enterprise Analytics API became legacy on October 29, 2026. They remained supported. Anthropic published one migration guide for these Enterprise reports and a different one for the legacy Usage and Cost API, so pick the guide that matches the endpoints you call.